A fleet of specialized Claude agents can feel disorienting to someone whose mental model is a one-on-one chatbot. One answer is to treat agents like coworkers and give each a clear goal and focus area, much as people on a team have roles and responsibilities; when value feels mandated instead of felt and understood, "it's really hard to remember what the thing is for." This social rather than technical approach comes from Slack's Chief Product Officer, Jaime DeLanghe.